**For our postmortem timeline, can I use the arrival of `external_storage.failed` as the moment the bucket broke?**

That would place the start too late. Anthropic checks customer-owned storage buckets once a day, and this event (organization webhooks, in beta on the Claude API) usually arrives about 15 minutes after the check that the bucket fails. Measured from the change in your bucket, the event can be a day or more behind. Its `created_at` doesn't help either: that's when Anthropic first tried to send the event, not when the check ran.

Event counts won't show duration. While the bucket keeps failing, later daily checks don't send `external_storage.failed` again, so a multi-day failure doesn't produce one event for each day.